Sending a first message to Claude Opus 5.6 from a terminal, with no SDK involved, takes three `-H` flags in cURL. One says the payload is JSON, one passes the API key from the environment, and one states API version `2026-10-21`. Those flags set `Content-Type`, `x-api-key` and `anthropic-version` on a Claude API call to `https://api.anthropic.com/v1/messages`. The version below captures the JSON reply and reads its text blocks with `jq`.

```bash
response=$(curl -s https://api.anthropic.com/v1/messages \
  -H "Content-Type: application/json" \
  -H "x-api-key: $ANTHROPIC_API_KEY" \
  -H "anthropic-version: 2026-10-21" \
  -d '{"model":"claude-opus-5-6","max_tokens":16000,"messages":[{"role":"user","content":"Hello"}]}')

echo "$response" | jq -r '.content[] | select(.type == "text") | .text'
```